Priyanka runs the platform team at a logistics company whose infrastructure already lives in AWS. She wants her developers' Claude Code traffic to go through one service inside the company network, and she would like to see a complete deployment before designing her own.

The Claude Code docs include an AWS walkthrough for Claude apps gateway that matches this. It provisions the gateway with Amazon Bedrock as the model upstream, meaning the service that the gateway forwards model requests to. For compute she chooses either Amazon ECS on AWS Fargate or Amazon EKS.

One caution shapes her plan. The configuration is a working example for customer-managed infrastructure, not a supported production deployment. Priyanka should use it to learn how the pieces fit together and then adapt it to her own environment.